**I'm new to Claude Enterprise analytics and see the same project and skill field names twice per user. Do they mean different things?**

They measure the same thing under different conditions. The List User Activity endpoint (`GET /v1/organizations/analytics/users`, which needs a `read:analytics` API key) returns `chat_metrics` and, where the feature is available, `chat_cowork_unified_metrics.chat`. In the second object, `distinct_projects_created_count`, `distinct_projects_used_count`, `distinct_skills_used_count` and `shared_conversations_viewed_count` are defined just like their namesakes in `chat_metrics`. The difference is that they cover activity recorded while members had Chat and Cowork unified turned on, the mode that brings Cowork's features into claude.ai chat. Don't extend this to every field: the unified `message_count` should not be compared directly with `chat_metrics.message_count`.